**Q: I can pin a custom ripgrep binary for Claude Code's sandbox in our repo's project settings, so everyone picks it up, correct?**

Not after Claude Code 2.1.232. That release changed `sandbox.ripgrep` so it is honored only from user settings, managed settings and settings passed with `--settings`. Project settings can no longer override the sandbox's ripgrep binary.

If the override is server-managed instead, expect an approval step. Version 2.1.232 also made the managed settings approval dialog require approval for server-managed overrides of sandbox binaries. Three keys are covered: `sandbox.bwrapPath`, `sandbox.socatPath` and `sandbox.ripgrep`.